A Zoom Video SDK token is short-lived and is generated on the server, and it exists as a runtime-only value. That is how the Zoom plugin in the anthropics/knowledge-work-plugins repository describes it in the environment variable reference of its video-sdk skill, where the names given are `VIDEO_SDK_TOKEN` / `VIDEO_SDK_JWT`.